**Q: Creating a Claude Managed Agents session gives me a 400 with `workspace_human_review_disabled`. What does it mean, and will I always get this error up front?**

The code means the workspace can't run sessions because Anthropic Human Review, Anthropic's review of what automated safety monitoring finds, is off and the workspace doesn't meet the conditions for running sessions without it. Both creating a session and sending one a message usually return this 400 error.

You won't always see it up front. In some workspaces the request succeeds and the session fails later, when it runs, so a successful create call doesn't prove that the workspace supports sessions. To avoid these limits, use a workspace that has Anthropic Human Review on.